**Q: The pause request returned successfully, so the agent is stopped as of that moment, right? Self-hosted Claude Managed Agents.**

Not yet. The response shows `status.type` as `pausing`, and the move to `paused` typically comes within 30 seconds. Rerun this Python SDK check until you see it:

```python
client = Anthropic()

agent = client.beta.agents.retrieve("agent_local_011CYm1BLqPXpQRk5khsSXrs")
print(agent.to_dict().get("status"))
```

Rely on the agent's status and not on the session labels. Your server's console can mark the agent's sessions **Idle** while the agent itself is labeled **Pausing…** or **Paused**, so **Idle** doesn't tell you which stage the pause has reached. Even `paused` covers only what the server has recorded about the agent's own sessions, so check for containers or pods that are still running.